**Stopping a skill's injected shell command**

Skills extend Claude Code with extra instructions and executable commands, and a skill may inject a shell command. To check that command first, and to prevent it from running when it breaks a rule of yours, attach a hook to the moment just before execution. Claude Code names that moment `PreSkillShellCommand`, and it is among the hook events that are able to block the action they precede.